`openStream` before `sendMessage` is the whole of stream-first ordering in Claude Managed Agents (beta). In this TypeScript sketch, `openStream` opens the session's SSE (Server-Sent Events) connection and `sendMessage` sends the session a message:

```ts
const stream = await openStream(sessionId);  // opens SSE connection
await sendMessage(sessionId, text);
```

The connection should be open before any event is sent. Swapping the lines, so that `sendMessage` is awaited first, is the wrong order: whatever the session emits before the stream opens never arrives on it.